**Typo in `ANTHROPIC_PROFILE`: silent fallback or error?**

*As I recall, the TypeScript SDK for Claude just moves on when the profile doesn't exist.*

That was v0, which skipped a missing profile. In `@anthropic-ai/sdk` v1 (API version `2026-10-21`), a client created without a credential in code throws an `AnthropicError` on its first request when its lookup reaches an `ANTHROPIC_PROFILE` that names no existing profile.

Calling `loadConfig()` with no argument throws the same error. It walks the same order as the client: `ANTHROPIC_API_KEY`, `ANTHROPIC_AUTH_TOKEN`, the profile named by `ANTHROPIC_PROFILE`, the workload identity federation variables, and finally the active profile on disk. Correct the profile name, or unset the variable if you intended a later source to be used.